Placing the cursor over a point or a page element without clicking it is a separate operation in the browser toolset of Claude's beta Messages API. The reference describes it as "Move the cursor to a coordinate or element without clicking." The action that carries this description is named `hover`, and its input is typed as `BetaBrowserHoverInput`.